Pulling work items off the queue of a `self_hosted` Claude Managed Agents (beta) environment can end in either of two ways. In the default mode, the same process that claims an item also runs the session. In the other mode, each claimed item goes to a script you supply, which takes the place of in-process tool execution. Both modes come from one `ant` CLI command, `ant beta:worker poll`, and the `--on-work` flag selects the second:

```bash
ant beta:worker poll --on-work ./dispatch.sh
```